**Making an agent run appear inside your application's trace**

An agent run that shows up as a disconnected root is hard to relate to the application code that triggered it. With the Claude Agent SDK, the fix is to have an OpenTelemetry span active in your application at the moment `query()` is called. The per-turn `claude_code.interaction` span (part of beta tracing) then lands beneath your span. This works because the SDK passes W3C trace context to the Claude Code CLI child process on its own, through the environment variables `TRACEPARENT` and `TRACESTATE`.